**I've been running product-legal for a while and want to revisit one piece of my setup. My understanding is that `--redo` always reruns the whole interview. Right?**

Not always. The closing note of the `cold-start-interview` skill, part of the product-legal plugin in Anthropic's claude-for-legal repository, says you can name a section to re-interview only that part of your practice profile:

```
/cold-start-interview --redo <section>
```

The full re-interview is the form with no section named, `/product-legal:cold-start-interview --redo`. The note also offers a second route for targeted changes: edit the config file directly. That file is the practice profile, the plain-text record of your setup answers, stored at `~/.claude/plugins/config/claude-for-legal/product-legal/CLAUDE.md`.